The bash tool (`bash_20250124`) and the text editor tool (`text_editor_20250728`) of the Claude API come without an Anthropic-hosted sandbox. They are client-side tools, meaning that the developer's code performs each action Claude requests, and Anthropic hosts no sandbox for tools of that kind. A sandbox here is an isolated place to carry out those actions. Any such environment, for example a container or a virtual machine for the bash tool, is the developer's to host.